Admin permissions are the part of a Claude Enterprise custom role that opens specific administrative areas, like billing or privacy, to members without making them Owners. They are configured on the Permissions tab of the role editor, where an admin setting is given one of three levels: No access, Can view, or Can manage. No access hides the area, Can view is read-only, and Can manage grants full read and write access. Some areas lack a level: Analytics has no Manage, and User Management has no View. These permissions apply only to members whose role is "Custom."